**How to attach a tunneled MCP server to a Claude Managed Agents session in the Console**

MCP tunnels on Claude Platform, in research preview, give an agent a route to Model Context Protocol (MCP) servers inside your private network. Before you start, confirm that the tunnel is active, meaning that it has an active CA certificate and that your tunnel stack (cloudflared plus Anthropic's proxy) is connected. An active tunnel serves Claude Managed Agents and the Messages API. A Console-created tunnel is not offered as a claude.ai connector.

1. Open the Sessions page at `platform.claude.com/sessions` and create a session.
2. Select **Create new agent**, which lets you edit the MCP server list.
3. Under **MCP servers**, click **MCP server** and open the dropdown.
4. Pick your tunnel. Tunnels that belong to the session's workspace and have at least one active certificate are listed first, above the public connector catalog.
5. Enter the **Subdomain** that your proxy routes to a specific MCP server.
6. Enter the **Path** that this server expects.
7. Read the **Resolves to** line, which shows the exact URL.

The two fields come from different places. The subdomain forms the host, `<subdomain>.<your-tunnel-domain>`. The path is set by the upstream server, since the proxy passes it along untouched. A FastMCP server on the `streamable-http` transport serves at `/mcp`, while other servers might use `/` or something custom, so check the documentation of the server you run.

Attaching the tunnel does not log the agent in to the server. The tunnel only carries encrypted traffic. When the server demands OAuth or a bearer token, provide it just as you would for any other MCP server.